A release engineer spends half an hour of every release watching builds crawl across several platforms. She wonders whether slow packaging alone could justify changing languages.

It did for Mike Krieger, co-lead of Anthropic Labs, according to Anthropic's July 16, 2026 code migration article. His team's internal tool ships to users as a single binary. Producing that binary with the Python toolchain took roughly eight minutes per platform, which added up to a 30-minute wait across the build matrix on every release. That compile step was the impetus for porting the tool to TypeScript. Afterward, the same compile took about two seconds, the binary started 6x faster, and the team was able to retire a separate deployment pipeline.